**`workflow_run.status_ended` after an archive or delete**

`workflow_run.status_ended` marks the end of a dynamic workflow run in a Claude Managed Agents session (beta). If the server accepts an archive while runs are open, each of them ends with `result.type: "stopped"`. The event doesn't arrive on the stream in that case, and neither does the `phase_ended` event of any workflow phase that was still open. List the session's events to read both. Deletion leaves less behind: after an accepted delete, no `workflow_run` event reports that the session's runs ended.